The `ncr-writeup` skill in Anthropic's Claude for Manufacturing plugin has Claude search history at the moment a new nonconformance report (NCR) is being written. Claude looks through prior NCRs and CAPAs (corrective and preventive actions) in the Microsoft 365 quality document library and reports whether the earlier fix held. Where containment places parts at a customer, the skill also has Claude draft the escape notification automatically, against its contractual clock.